**Q: When adopting owner-liveness-sweep for the first time, I take it `seed` is the mode to use, and that owners who've already disappeared don't get written into the baseline. Have I got that straight?**

Yes on both points. In the `owner-liveness-sweep` action of anthropics/claude-plugins-community, `seed` exists for initial adoption. It writes a fresh baseline from live results, where the baseline is the file `.github/owner-baseline.json` that maps each lowercased owner login to its GitHub account id. Any owner that doesn't resolve during seeding is reported and is never baselined. Later upkeep goes through the other maintenance mode, `refresh`, which adds unbaselined live owners, prunes orphans and leaves existing recorded ids untouched.